A training manager is preparing a short session for sales and finance staff who want to build small tools for themselves. He needs a few principles and a reason why non-engineers are suited to the work.

Anthropic's January 2026 article on growth marketer Austin Lau's workflows lists four best practices for non-technical people building with Claude Code. They are to start with small, repetitive steps; to let curiosity drive the work; to talk to Claude as if explaining a problem to a colleague; and to build on resources that already exist. The article also supplies the argument. Non-technical employees, it says, are already subject matter experts in their own domains: they understand their workflows, feel the friction points and know exactly what they need from an output. Claude Code, it argues, lets them fix recurring technical problems themselves.